**`phone:read:common_area`**

`phone:read:common_area` is the Zoom Phone granular OAuth scope that the Zoom plugin's granular scopes reference assigns to two Common Areas endpoints: "List common areas" and "Get common area details". The plugin is partner-built and lives in the anthropics/knowledge-work-plugins repository. Both endpoints are listed with the same two forms of the scope:

```
phone:read:common_area:admin
phone:read:common_area:master
```

The listing endpoint therefore shares its scope with the details endpoint and has no separate `list_` scope of its own.